# Lab notebook: a slow Claude API inventory agent

**Setup.** The agent answers stock questions in a loop of Claude calls and tool calls. The logs show many model calls per task, with long gaps between them.

**Entry 1: too many calls.** Four levers reduce the number of model calls in an agent loop:

- Prefetch what the application already knows, here the warehouse ID. Risk: the first visible output may come later.
- Return more per call, such as larger result pages. Risk: bigger pages add input tokens.
- Move steps to code, such as the unit conversion.
- Use programmatic tool calling.

**Entry 2: the gaps.** The stock and supplier lookups are slow, read-only and independent of each other, so they can run concurrently and start as each call finishes streaming. Repeated lookups can be cached, and both get timeouts. The reservation tool has side effects and must follow the lookup, so it stays in order. The in-memory label lookup is near-instant and is left alone. The custom forecast tool takes minutes, which makes it the case for async tools, with its output handled safely.

**Entry 3: concurrency above the tool level.** Running things at once applies at two further levels. Independent subtasks, such as checking three regions, can go to subagents side by side. Each subagent reads its own context, so cost can rise, and requests sent together don't share a cache. For a whole job, independent tasks can run concurrently until rate limits become the bound.

**Status.** All of these are proposals until a timed comparison shows a shorter wait and the eval shows that quality held.